A graduate student studying long-running agents is reading the code of a published demo and asks how it notices that a session has hit a dead end. The code is Anthropic's Long-Horizon Coding Agent Demo, the archived riv2025-long-horizon-coding-agent-demo repository built for AWS re:Invent 2025, in which an agent turns GitHub issues into full-stack applications.

According to the demo's onboarding guide, the agent detects error conditions by string matching in tool output. The function to read is `_detect_completion_signal()` in `claude_code.py`. It treats three phrases as terminal conditions: "prompt is too long", "JSON buffer size" and "image size error". The mechanism is therefore a search through the text that tools return, and the student can trace each terminal condition by finding its phrase in that function.